# Decision guide: which scope and surface for a Claude Code plugin?

When you install a Claude Code plugin, which is a package of skills, agents, hooks, MCP servers or other components, you choose an install scope that sets who has it enabled and where.

**You want the plugin wherever you work on this computer.** Choose user scope. It applies to you in every project on the machine. One install is enough for the terminal, the VS Code extension and local sessions in the desktop app: these three share settings files, so installing at user scope in any one makes the plugin available in the other two on that computer.

**The whole team should have it in one repository.** Choose project scope. The plugin is enabled through `.claude/settings.json`, which is committed to the repository, and it applies to everyone who works there. Tell your collaborators that one step remains for them, because each person still installs the plugin on their own machine.

**It matters to you alone, in one codebase.** Choose local scope, which enables the plugin for you in this repository and nowhere else.

Two situations need separate thought.

**You work in a cloud session.** Don't count on your local installs there. A cloud session, whether in the browser at claude.ai/code or elsewhere, does not load the plugins recorded in your local settings.

**You or your colleagues use claude.ai or Cowork.** Plugins in the Claude Code format install on those surfaces too, but the set of components that loads there is different. Check which components are supported on claude.ai and in Cowork before assuming that a plugin provides there what it provides in Claude Code.